**New to this: how do I actually set up multi-level ticket classification with Claude?**

There are two steps, and the order matters.

First, organize your intents, meaning the things customers want from their tickets, in a taxonomic tree. Broad categories sit at the top and specific intents sit beneath them.

Second, create a series of classifiers at every level of that tree. This makes cascading routing possible: a ticket gets a broad category from the top classifier, then passes to the sub-classifier for that category, which narrows the label further.

On the Claude API, this design is meant for cases with 20 or more intent categories, where a single prompt holding all the required examples can become unwieldy.